Utility scripts in an Agent Skill, such as `validate_form.py` or `analyze_form.py`, are programs that Claude can run through bash. Before the Skill is shared, each should meet four standards. It solves the problem rather than deferring to Claude. Its error handling is explicit and helpful, for example naming a missing field and listing the available ones. It is clearly documented. Finally, it has no "voodoo constants," meaning that every value in it is justified.